**When I mark the last block of a Claude API request with `cache_control`, does it save a checkpoint for each block leading up to it? I've been picturing it that way.**

That picture is wrong. A marked block, known as a cache breakpoint, produces exactly one cache entry: a hash of the prefix that ends at that block. Claude's prompt caching writes only at breakpoints, so the positions before the marker get no entries of their own.

Suppose your first request has 10 blocks and only block 10 is marked. Afterward the cache holds one entry, at block 10, and nothing at blocks 1 through 9. If you want an entry to exist at some earlier position, a request has to put a breakpoint there.